**Applying extra managed settings to Claude Duet for Mac**

An admin who wants Claude Duet for Mac to obey more than the computer use, folder, and organization limits it picks up from Claude Desktop's configuration profile needs an additional profile. The key names stay the same, but this second profile targets a different preference domain: `com.anthropic.aibo.macOS`. Settings in it take effect only if the profile enforces them, so an unenforced value doesn't count. Team organizations can use the Mac app, as can Enterprise organizations in the private beta.